# Forum thread: "My photo call works. How do I grow it into an agent?"

**Question.** I run a bike repair service. This Python SDK call to Claude's Messages API already works:

```python
message = anthropic.Anthropic().messages.create(
    model="claude-opus-5-6",
    max_tokens=1024,
    messages=[{"role": "user", "content": [
        {"type": "image", "source": {"type": "url", "url": image_url}},
        {"type": "text", "text": "What is in the above image?"},
    ]}],
)
```

Next I want Claude to look up parts through my supplier's API and enter jobs in an old desktop booking program. Which features do I need, and does the Messages API restrict my choice of model?

**Accepted answer.** Your request has the right form for vision: `content` is a list holding an image block and a text block, where a text-only call can use a plain string.

For the supplier lookup, use tool use. It equips Claude with tools that call external services and APIs from within the Messages API.

The booking program calls for something different. The computer use tool is the one that controls desktop computer environments.

Once these steps run as an agentic loop, look at task budgets. Setting `output_config.task_budget` gives Claude a token budget that covers the loop from start to finish. Remember that it is advisory.

On models, the Messages API itself is available on all of them. Its platforms include the Claude API, Amazon Bedrock, Claude Platform on AWS, Claude Models on Google Cloud and Microsoft Foundry. Its data-handling status is eligible for HIPAA readiness and eligible for zero data retention, with restrictions on the latter applying to Covered Models. Those statements describe the Messages API, so check each tool's own page for what that tool supports.